While reading logs, Oksana notices that an MCP client sent her authorization server a full web address where she expected a short ID. Her code looked it up in the database, found nothing, and rejected the request:

```
client_id=https://app.example.com/oauth/metadata.json
redirect_uri=http://localhost:3000/callback
```

The client is using a Client ID Metadata Document. In the flow from the Model Context Protocol proposal SEP-991, created 2025-07-07, the client's authorization request carries its metadata URL as the `client_id`. The authorization server authenticates the user, detects the URL-formatted `client_id`, and fetches it:

```
GET https://app.example.com/oauth/metadata.json
```

The response is a JSON document with fields such as `client_id`, `client_name` and `redirect_uris`, which the server then validates. To support these clients, Oksana adds the detection and the fetch. SEP-991 is a historical record, and the current MCP specification defines the authoritative behavior.